Every evening, a beekeeping advice app updates one sentence in its standing instructions to mention tomorrow's weather. The developer expected only that sentence to be reprocessed, yet long conversations that were cheap to continue now get processed afresh.

This follows from how prompt caching on the Claude API is ordered. Prompt caching reuses an unchanged prefix of the request, and that prefix is built as `tools` → `system` → `messages`. Editing any level invalidates that level and every level after it. The weather edit sits in `system`, so it also invalidates the cached messages, while the cached tool definitions stay valid. Had the developer changed a tool's name, description or parameters, the entire cache would have been invalidated, because `tools` comes first. Keeping `tools` and `system` unchanged during a conversation avoids both losses.